How long are prompts kept once a sports-commentary generator runs on Claude Models on Google Cloud (Anthropic managed)? Its developer already wrote an internal note describing data handling on the first-party Claude API and expects to redo it from scratch using Google's rules.

The note mostly carries over. Anthropic is the data processor on the Anthropic-managed offering, and the data retention policy matches the first-party Claude API.

Two additions are worth recording. Zero data retention (Legacy ZDR), under which prompts and responses are not stored at rest after the response returns unless law or misuse prevention requires it, is available on request. HIPAA readiness, Anthropic's arrangement for safeguarding protected health information, is available as well, with requirements documented specifically for this platform.

None of this extends to Claude Models on Google Cloud (Google managed), where the cloud provider is the processor and its policies govern.